**I'm drafting a runbook for getting our forward proxy's root certificate into the MCP tunnel images. What's the sequence?**

For a Claude Enterprise MCP tunnel behind a TLS-intercepting forward proxy, write five steps in this order:

1. Verify the images that Anthropic published, and keep their digests.
2. Save the forward proxy's CA certificate.
3. Write the Dockerfile.
4. Build the images and push them to your registry.
5. Pin your digests in the deployment.

The digests from the first step feed the build in the fourth. Name an owner in the runbook as well, because you're responsible for keeping the images that you build current. Limit the builds to the images that your inspection choice needs.